**Worked Example: A Product Team Adopts Memory in the Claude App**

Consider a product manager on a Team plan who has been restating the same specifications at the start of every chat. Memory, which Anthropic introduced in the Claude app on September 11, 2025, addresses this problem: Claude remembers the projects and preferences of a user and their team, which removes the need to re-explain context. Team and Enterprise plan users were the first to receive it, with the rollout beginning on launch day.

The manager enables memory in Settings and, at initial set-up, lets Claude generate memory from past chats. To test the result, she asks, "what were we working on last week?" A question of this kind reveals what Claude remembers across existing chats and connected tools.

Her case matches one of Anthropic's own examples, product teams maintaining specifications across sprints. The feature concentrates on professional context and work patterns: a team's processes, client needs, project details and priorities. Anthropic gives two other examples, in which sales teams keep client context across deals and executives track initiatives without constantly rebuilding context.

Suppose the manager previously used a different AI tool. She can bring her memory details over from that tool into Claude. If she later wants a backup, or needs to migrate, she can export her memory from Claude.